Clicking "Fit chart" in a bicycle-parts shop spawns a second page that the shopping agent never asked for, and unless it's told, Claude has to call `list_tabs` to find it. The browser use tool (`browser_toolset_20260801`) lets your executor announce it on the click's own result. Return the acknowledgment plus a `browser_state` block that lists every tab and names the new one:

```json
"content": [
  { "type": "text", "text": "Clicked element ref_5." },
  {
    "type": "browser_state",
    "tabs": [
      { "tab_id": "tab-1", "title": "Parts", "url": "https://example.com/parts", "active": true },
      { "tab_id": "tab-2", "title": "Fit chart", "url": "https://example.com/fit" }
    ],
    "state_changes": [{ "type": "tab_opened", "tab_id": "tab-2" }]
  }
]
```

Mark `"active": true` on whichever tab your executor left in front. If the click had failed, there would be no `tab_opened` entry at all; the tab would just appear in `tabs` on the next successful result.